**Q: So my background loop has shown nothing for ten minutes. It pipes the Managed Agents session JSON into jq. Is the agent slow, or is it me?**

It could be either. Anthropic's launch-your-agent skill notes that Claude Managed Agents runs of 8–10+ minutes are normal. It also tells Claude to poll with Python, not jq, because the session payload embeds the agent's system prompt with literal newlines and control characters that jq rejects. Save the `GET /v1/sessions/$SESSION_ID` response to `/tmp/sess.json`, then parse it:

```bash
python3 -c "import json; d=json.JSONDecoder(strict=False).decode(open('/tmp/sess.json').read()); print(d['status'], [e.get('result') for e in d.get('outcome_evaluations',[])])"
```

The skill's other rule is to run the first poll in the foreground and confirm that it parses before backgrounding the loop, because a poller that fails silently looks like a run still in progress.